Hoping to get an interlibrary-loan tool accepted, a librarian-developer wrote a cleanup script that strips every keyword he considered exotic from the input definition. It removes `title` and `additionalProperties`, but the tool is still turned away. The definition begins by merging a borrower part and a book part with `allOf`.

The script targets the wrong keywords. For custom tools in Claude Managed Agents (beta), `input_schema` accepts the JSON Schema keywords that MCP (Model Context Protocol) servers commonly emit, such as `additionalProperties` and `title`. It rejects `oneOf`, `anyOf`, and `allOf` at the top level, and reference keywords such as `$ref` anywhere.

Merge the two parts into one object:

```json
{
  "type": "object",
  "title": "LoanRequest",
  "properties": {
    "borrower_id": { "type": "string" },
    "isbn": { "type": "string" }
  },
  "required": ["borrower_id", "isbn"],
  "additionalProperties": false
}
```